Schrödinger calls Claude Code "a powerful accelerator" for its software work. In a statement on Anthropic's Claude for Life Science Teams page, the company says Claude Code lets it turn ideas into working code in minutes instead of hours. Schrödinger attaches two conditions to the claim: it applies to the projects where Claude Code fits best, and the company moves up to 10x faster only in some cases.